**Matcher values for `SubagentStart` and `SubagentStop` in Claude Code**

The `matcher` on a Claude Code `SubagentStart` or `SubagentStop` hook in `settings.json` selects which subagent types trigger the hook. For project-level and user-level subagents, its value is the `name` field from the agent's frontmatter. For a subagent that comes from a plugin, its value is the plugin-scoped identifier, such as `my-plugin:db-agent`. Scoped names contain a colon, so Claude Code evaluates them as unanchored regular expressions. Add `^` and `$` to match that one agent only:

```json
"matcher": "^my-plugin:db-agent$"
```